# How to check clients for Skills over MCP and Tasks

Suppose a Model Context Protocol (MCP) server publishes report-writing skills and also runs lengthy report jobs. Two official extensions apply, and these steps show how to assess the clients that would use them.

1. **Match each feature to its extension.** Skills over MCP (`io.modelcontextprotocol/skills`) lets a client discover skills and read their instructions and supporting files. Tasks (`io.modelcontextprotocol/tasks`) executes long-running operations asynchronously.

2. **Read the Skills column** of the community-maintained MCP Extension Support Matrix. Three clients are marked partial there: the host applications ChatGPT and Cherry Studio, and Microsoft Agent Framework among the frameworks and SDKs.

3. **Read the Tasks column.** Microsoft Agent Framework is marked partial again, so an agent built on it has incomplete support for both of the server's features.

4. **Keep marks in other columns separate.** A partial mark belongs to one extension. Kiro's partial mark is for MCP Apps, the extension for inline HTML interfaces, and Cherry Studio has one there too. Strands Agents is partial for OAuth Client Credentials, which is machine-to-machine auth.

5. **Note delivery limits if Events is added later.** The Events extension delivers upstream events by poll, push or webhook, and ChatGPT supports it by webhook only.

6. **Declare and test.** An extension is used only when client and server both list it in the `extensions` field of their capabilities. Run the skills and the jobs against every partially supporting client you target.